Aisha owns a small furniture workshop. One lumber supplier emails invoices as PDFs, a hardware dealer hands her paper ones that she photographs on her phone, and a new upholstery supplier isn't in her records at all. She would like to get all of this into her bill-paying system.

For Melio customers, the Melio plugin for Claude offers two ways in. The first is uploading: a vendor invoice can be supplied as a PDF or as an image, and it is used to create a bill. That covers both the emailed lumber invoices and the photographed hardware ones. The second is working in the chat itself, where users can add and update bills and vendors directly in the conversation. Aisha could add the upholstery supplier as a vendor that way, and later update a bill if its details change.